Customer emails flow into a car-rental agent, which writes case notes from them and submits the notes to a fleet API. The developer wants the API key kept apart from text that customers wrote.

In Claude Managed Agents (beta), an environment variable credential in a vault has an `injection_location` setting (`injectionLocation` in Java and PHP, `InjectionLocation` in C# and Go). It controls where the real secret replaces the placeholder that sandbox code sees. After confirming that the fleet API reads its key from a header, the developer sets:

```json
{"header": true, "body": false}
```

Request bodies are often assembled from content the agent reads, so a key placed there is more exposed. Two limits remain. Code can still use the key on every host the credential allows. A service that expects the key in the body gets the placeholder and rejects the request. Self-hosted sandboxes do not offer these credentials.